**`agent_toolset_20260401`**

`agent_toolset_20260401` is the type of the prebuilt toolset in Claude Managed Agents. It provides bash, file read/write/edit, and search tools. An agent receives the toolset when its `tools` list contains an entry with that type, passed to `client.beta.agents.create` in the Python SDK:

```python
tools=[{"type": "agent_toolset_20260401"}]
```

These tools execute in the session's environment, the container on Anthropic's infrastructure, and not in your application's process.